The Claude Console organization in a full Compliance API sandbox is the half that a developer creates without help, at `platform.claude.com`, using the same email address as the Claude Enterprise organization. The Claude Enterprise sandbox organization takes a different route: an Anthropic representative is contacted to provision it. When a Claude Enterprise organization already exists, its primary owner is able to switch on the Compliance API directly in claude.ai.